**Traces endpoint URL** and **OTLP endpoint URL** are two settings of a Claude API OpenTelemetry destination that must be handled together when the host changes. After editing the host in the **OTLP endpoint URL**, enter the destination's header values again. If a **Traces endpoint URL** is set, either give it that same new host or clear the field. A destination is the configuration that tells the API where to send spans and how to authenticate.